**Our California agency has decided to buy Claude through SITeS. Where do we begin, and what paperwork do we fill out?**

Begin by submitting a Contact Sales form to Anthropic. That starts your work with Anthropic's public sector team, which helps right-size the order and answers product questions. Next, complete Std. Form 20A, the Statewide Telecommunications/IT Order Request, whose electronic version is at cadtprod.service-now.com/ostp. On the form, list only the SKUs (product line items) you need from Exhibit B of the contract, found on pages 25–26. SITeS is the Statewide IT Shared Services program of the California Department of Technology (CDT), and the agreement is STP-GENAI-26-ANTHROPIC. The finished form is then submitted to CDT.